Helen, who automates expense reports, wants to shorten the template her agent uses to summarize its history and asks what each heading is for.

In Anthropic's example `COMPACT_PROMPT` ("Best practices for computer and browser use with Claude," May 13, 2026), every section targets a failure mode. User Instructions prevents task drift. Task Template lets the agent keep iterating without re-deriving the workflow. Constraints and Rules keeps it from violating known rules, and Actions Taken tracks past progress. Errors and Fixes stops failed approaches being retried:

```
5. ERRORS AND FIXES:
   - What went wrong and how it was resolved
   - Approaches that failed (so they aren't retried)
```

Progress Tracking prevents restarts and skipped items. Current State and Next Step together give an unambiguous entry point to resume.